A developer at a travel company runs an agent that launches helper agents, each calling tools over the Model Context Protocol (MCP). Login works. His trouble starts afterward: downstream services cannot tell who originally asked, helpers hold more access than they need, and shutting off the parent does not cut off its children.

The MCP Enterprise Interest Group treats this as identity propagation and session context, a topic adjacent to authentication but distinct in focus. This scope defines how verified identity is surfaced and conveyed across MCP clients, servers and downstream services for policy enforcement and audit.

Spawned-agent and delegated-agent use cases are included: identity lineage, least-privilege for child agents, descendant revocation, and auditability across multi-agent chains. His three symptoms match lineage, least-privilege and descendant revocation, so he can bring them to the group as use cases.